A Claude Code marketplace file, the catalog that plugins are installed from, should list at least one entry in `plugins` and carry a `description` at its top level. Leaving either out draws a warning from `claude plugin validate`. With nothing in `plugins`, the validator prints `Marketplace has no plugins defined`. Without the top-level `description`, it prints `No marketplace description provided`.